**How to start a Claude Managed Agents outcome in Python**

An outcome gives a Managed Agents session (beta) a task plus a rubric that a grader scores the work against. `sessions.create()` has no field for it, so the basic recipe has two steps: create a normal session, then send it a `user.define_outcome` event.

```python
session = client.beta.sessions.create(
    agent=AGENT_ID,
    environment_id=ENVIRONMENT_ID,
    async_tools={"type": "enabled"},
    title="Financial analysis on Costco",
)

client.beta.sessions.events.send(
    session_id=session.id,
    events=[
        {
            "type": "user.define_outcome",
            "description": "Build a DCF model for Costco in .xlsx",
            "rubric": {"type": "text", "content": RUBRIC_MD},
            "max_iterations": 5,
        }
    ],
)
```

1. **Create the session** with your agent ID and environment ID. Both calls above live under `client.beta.sessions.*`, so the Python SDK supplies the `managed-agents-2026-04-01` beta header automatically. You add no header for outcomes.
2. **Send the event.** `description` is the task the agent works toward, and `RUBRIC_MD` holds your Markdown criteria.
3. **Send nothing else to get it moving.** Receipt of the event starts the agent. A specific description like the one above needs no accompanying `user.message`.
4. **Look for the echo.** The event comes back on the session's event stream carrying two values that the server assigns: `outcome_id` and `processed_at`.

To save a round trip, the same event can be placed in the session's `initial_events` array at creation. The rules for the event are unchanged. The array may hold only one `user.define_outcome`, and that event must include a `rubric`; breaking either condition rejects the entire create with a 400.